A plugin author named Tomasz added a second search folder to his editor's AI agent so that it could pick up instructions installed by other tools. One repository now has two sets of review instructions with the same name, both inside the project, and he has to decide which one to load.

This is an Agent Skills name collision within a single scope. Two skills named `code-review` were found, one under `<project>/.agents/skills/` (the cross-client location) and one under `<project>/.<your-client>/skills/` (the client's native location). The rule that project-level skills override user-level skills doesn't settle it, because both are project-level.

Within the same scope, either first-found or last-found is acceptable, provided that the client picks one and stays consistent. Tomasz chooses first-found. His agent also logs a warning whenever a collision occurs, which tells the user that a skill was shadowed.